**Checking that AWS has the right identity provider for Claude Tag**

A correctly created OIDC identity provider for Claude Tag has two telltale values in IAM: a `Url` of `identity.anthropic.com/agents`, and a `ClientIDList` that includes `sts.amazonaws.com`. AWS drops the `https://` scheme when it saves the URL, so its absence is not an error. To see both fields, pass your provider's ARN to the AWS CLI's `get-open-id-connect-provider` command:

```
aws iam get-open-id-connect-provider --open-id-connect-provider-arn <provider ARN>
```